**Q: So Sourcegraph just has Claude write its feedback reports and sends them straight to product managers with no human edits, right?**

Not quite. People still edit the report before it goes out. Justin Dorfman, Open Source Community Manager at Sourcegraph, described the steps in Anthropic's case study on the company's use of Claude for Work: "All we need to do is choose a Project, upload a PDF, and Claude outputs a structured report in seconds." He estimated that this draft covered most of the work but not all of it: "Claude gets it 95% of the way there, and then our team adds final refinements before sending the report to the product managers." The model version Dorfman named in the study, when discussing what came next, was Claude 3.5 Sonnet.